"(Recommended)" is the label on the first option of each decision in `/claude-api build-eval`, the `claude-api` skill's command for building an eval of a Claude app. Choices such as grader type, where inputs come from, what "good" means and which guardrails matter arrive as multiple-choice questions with Claude's pick at the top. Someone who trusts the defaults clicks through in seconds, and someone who does not can override at the exact point they care about.